A shared settings file gives every agent at a textile pattern studio the same guiding model, `claude-opus-5-6`. One designer's agent is about to move to Claude Mythos 5.2, and the developer intends to keep the shared value.

That agent needs an override. The guiding model is the Claude Managed Agents (beta) advisor, which the primary thread consults mid-turn. An agent on Claude Fable 5.2 or Claude Mythos 5.2 accepts only two advisors: `claude-fable-5-2` or `claude-mythos-5-2`. Anything else, `claude-opus-5-6` included, is an invalid pairing, and pairing is checked when the agent is saved, where an invalid one returns a 400.

The moved agent's `multiagent` block should therefore change along with its model:

```python
multiagent={
    "type": "multiagent_20261001",
    "advisor": {"type": "enabled", "model": "claude-mythos-5-2"},
}
```

Setting `model` to `claude-fable-5-2` is equally accepted. Agents on these two models get redacted advice, which the client cannot read.